Playground access comes with any organization role in a Claude Console organization, so the choice of role turns on what else a member needs. A finance colleague who handles billing fits `billing`. A programmer who only needs Claude Code fits `claude_code_user`, whereas one who must manage API keys fits `developer`. For a product manager who just wants to try prompts in the Playground, the baseline role is enough, and that role is `user`. These names don't describe Claude Enterprise organizations.